**Two things a pending confirmation doesn't guarantee**

A pending confirmation is a tool call that waits for you to allow it. In Claude Managed Agents (beta) with async tools, where the agent calls tools from scripts, it guarantees neither order nor a blocked outcome. On order, a call that you allow can start while an earlier call is still waiting. On outcome, the agent can find another way to the waiting call's goal before you give your answer. Plan for both whenever a call is left waiting.